**Showing the diff of an edit Claude made (TypeScript Agent SDK)**

To display what the `Edit` tool changed, an app can use the hunks in `structuredPatch`, each with `oldStart`, `oldLines`, `newStart`, `newLines` and `lines`. The same result gives `filePath`, `oldString`, `newString`, `originalFile` (string or null) and the booleans `userModified` and `replaceAll`. When `gitDiff` is present, it adds a `status` of `modified` or `added`, counts of `additions` and `deletions`, and the `patch` text. The TypeScript Agent SDK names this type `FileEditOutput`.

```typescript
import type { FileEditOutput } from "@anthropic-ai/claude-agent-sdk/sdk-tools";

function printHunks(out: FileEditOutput) {
  for (const hunk of out.structuredPatch) console.log(hunk.newStart, hunk.lines.join("\n"));
}
```